**Q: My QuickBooks report has a whole stack of income and expense lines. Which numbers does the tax-season-organizer skill use for a quarterly estimate?**

Three fields matter: `Total Income` (gross revenue), `Total Expenses` (all operating expenses) and `Net Ordinary Income`, which is income minus expenses and serves as the basis for the tax calculation. The skill, part of Anthropic's small-business plugin, gets them from a QuickBooks Profit & Loss report running from January 1 through the last day of the most recently completed quarter. If QuickBooks returns multiple income or expense categories, Claude is told to sum them, since the goal is a single bottom-line net profit figure.